Deploying a Claude ticket routing prompt in a test production setting, together with running evaluations, is how a team learns how well the prompt works. A ticket routing prompt asks Claude to sort customer support requests into predefined categories. Its quality is hard to judge without that deployment and those evaluations, and prompting often needs testing and optimization before it is production ready.